`awsRegion` is how TypeScript spells the option that tells an Anthropic SDK client for Claude in Amazon Bedrock (the `bedrock-mantle` endpoint) which AWS region to call. The same option is `aws_region` in Python and `AwsRegion` in C#. Go writes it `AWSRegion`, as a field of `bedrock.MantleClientConfig`.

```typescript
import { AnthropicBedrockMantle } from "@anthropic-ai/bedrock-sdk";

const client = new AnthropicBedrockMantle({
  awsRegion: "us-east-1"
});
```

The option is passed when the client is created. A program that doesn't pass it can rely on the `AWS_REGION` environment variable instead.